After moving his grocery assistant to a newer model, a developer finds that the sentences explaining the product cards no longer appear in the chat.

The commerce-ui-tools skill in anthropics/commerce-agents accounts for this. According to it, the 5.5 models return text written beside a tool call as a thinking block, which no host shows. So the reply's text is the turn's last round, a round that calls no tool.

On an earlier model the order differs. The text goes ahead of the components, and a round of clean components with `present_suggestions` (the suggestion-chip tool) beside them ends the turn. That behavior is `close_on_presentation`, decided by `round_closes_turn` in `commerce_common/turn.py`. On the Agent SDK runtimes it runs through a `PostToolBatch` hook, `close_on_presentation_hook` in `commerce_common/agent_sdk.py`.